**Q: We mostly use iCapital, and a colleague told me it might not give the alts brief the fund names or strategies the way Addepar does. Is that right, and what happens then?**

Your colleague is right, according to the `/alts-brief` skill in Anthropic's Claude for Financial Advisors plugin. The skill states that Addepar returns a fund's name, strategy and vintage, while iCapital may return none of these. When those details are absent, the skill tells Claude not to infer them. Claude is directed to take them from one of three other places: the advisor, a statement the advisor has uploaded, or a document in the firm's document store. In practice, an iCapital position without a strategy label gets that label from you or from paperwork, and not from a guess.